Default Workspace is ruled out as a target when you set up a customer-managed encryption key (CMEK) on Claude Platform on AWS. A workspace that already has a key attached is ruled out too. Among the remaining workspaces, a brand-new one is the best candidate, because attaching your key doesn't move older data: anything stored before the attachment stays under Anthropic's key.